"It got more expensive," reports the engineer of a car manual Q&A tool after marking the long, unchanging start of each prompt for reuse on the Claude API. Her test fired all the sample questions at once and averaged the cost over every request.

The feature is prompt caching, and the test setup is hiding its benefit. Cache writes are billed at 1.25x, so a measurement taken on a cold cache is dominated by writes, and a free win reads as a regression.

Validating a caching change requires a warm cache, which takes two adjustments:

1. Run the sample sequentially, one request after another.
2. Measure from the second request on, leaving the first out of the comparison.

She then reads cost per task from those warm requests alongside the pass rate, and decides whether to keep the change.